**Q: I'm writing a logger for Claude Messages API calls. Where do I find token counts, and how can I tell that a reply got cut off?**

A: Token counts are in `usage`, as `input_tokens` and `output_tokens`. For truncation, read `stop_reason`: `max_tokens` means that the request's `max_tokens` limit ended the response, and `end_turn` is the value in an ordinary finished reply like this one from Claude Opus 5.6:

```json
{
  "id": "msg_01XFDUDYJgAACzvnptvVoYEL",
  "type": "message",
  "role": "assistant",
  "content": [{"type": "text", "text": "Hello!"}],
  "model": "claude-opus-5-6",
  "stop_reason": "end_turn",
  "stop_sequence": null,
  "usage": {"input_tokens": 12, "output_tokens": 6}
}
```

The other fields are `id`, `type` (`"message"`), `role` (`"assistant"`), `model`, `stop_sequence` and `content`. The reply's text sits inside `content`, which is an array of blocks and not a string.